**Claude API Files endpoints**

The Files endpoints of the Claude API cover five operations. Upload File and List Files share one path, while the other three address a single file by its `file_id`:

```
POST   /v1/files                     Upload File
GET    /v1/files                     List Files
GET    /v1/files/{file_id}/content   Download File
GET    /v1/files/{file_id}           Get File Metadata
DELETE /v1/files/{file_id}           Delete File
```

Every one of these paths begins with `/v1/files`, and three HTTP methods appear across them: POST, GET and DELETE.